Live captions in the Zoom Video SDK for Web arrive in two forms that a user interface treats differently. Interim results get updated in place, while final transcriptions stay on screen permanently. An app tells them apart by one boolean in the `caption-message` event payload, false for interim and true for final. In the transcription guide of the Zoom plugin for Claude, that boolean is the field `done`.

```javascript
client.on('caption-message', (payload) => {
  if (payload.done) {
    addFinalTranscription(payload.displayName, payload.text);
  } else {
    updateInterimTranscription(payload.displayName, payload.text);
  }
});
```